Tests for a kitchenware retailer's restocking agent compare only the sequence of tool calls between runs. The developer reasons that identical lookups must give identical advice.

A made-up inventory case for interleaved thinking, the Claude feature that adds thinking between tool calls, shows otherwise. A user asks whether product MUG-7 will sell out before a reorder lands. Both approaches call `get_record` for MUG-7 (stock 140, weekly sales 20, 35, 61) and then for supplier SUP-2 (lead time 2 weeks).

- **Thinking once:** answers that stock should last the 2 weeks.
- **Interleaved thinking:** notes that sales are climbing, so an average would be too low, then reasons that 2 weeks of this growth need more than 140 units. It predicts a likely sell-out in the second week.

The tests should check conclusions too. The feature is part of adaptive thinking on models such as Claude Opus 5.6.